Tired of confirming the same test commands, a backend developer named Amara wrote one broad pattern from memory that was meant to cover them all. Claude Code still stops and asks, and three rewrites of the pattern haven't helped.

What she wrote is a wildcard permission rule. Patterns that allow commands go in `permissions.allow` in `.claude/settings.json`. When such a rule doesn't match, the advice is to build it incrementally:

1. Approve the commands interactively first. Picking "always allow" at the prompt makes an approval persist, whereas approvals otherwise last for the current session by default.
2. Check what got written to settings.
3. Generalize from those entries.

This way Amara starts from text that Claude Code wrote itself. The `/permissions` command also lets her manage rules interactively.